While building a review service for a law firm's research assistant, a developer notices that some requests contain a single message with no user question before it. She suspects truncation.

Those requests are tool call frames from Inference hooks, a Claude Enterprise-only feature in which Anthropic asks the organization's AI security server to allow or deny. In a frame with `type` `"tool_call"`, `messages` holds only the `assistant` message Claude just produced: any `text` blocks, plus one `tool_use` block per listed call, in the order the model produced them. The earlier conversation is omitted because the prompt frame, sent before that model call, already carried it.

She should read the final entry, since the protocol may later add earlier messages ahead of it. In Python, with the parsed JSON body in `frame`:

```python
latest = frame["messages"][-1]
calls = [b for b in latest["content"] if b["type"] == "tool_use"]
```